Before showing a homemade automation to his department, a demand generation manager wonders how other marketers tend to respond to tools a non-engineer built. One account comes from Anthropic's January 26, 2026 article about growth marketer Austin Lau. Lau had used Claude Code to build a Figma plugin that produces ad creative variations in one click and a workflow that helps refine Google Ads copy and exports it to upload-ready CSV files. According to the article, he had demoed these workflows to both colleagues and customers, and they all had the same reaction: "why haven't we done this?" That reaction is Anthropic's report of Lau's demos, covering the colleagues and customers he had shown the workflows to by that date.